Some organizations that finish with a customer-owned bucket in the Enterprise Frontier Safeguards (EFS) beta must talk to their Anthropic account team before cutting off Anthropic's access. One group is on Claude Platform on AWS, with a bucket that a workspace has already used. The other is on Claude Platform with an Amazon S3 bucket, where Anthropic's records don't show Claude being used for internal tools alone. Both groups are barred from the action that ends Anthropic's use of a bucket: deleting its storage destination.